When a developer wants Claude to work toward one target across all the requests of a tool loop, a per-request setting is the wrong instrument. In the Claude API, `max_tokens` starts over with each request, while a loop of tool calls and tool results is a single assistant turn that can span many of them. The feature that gives Claude a turn-level target, including when thinking is in use, is the task budget.